**`kind` and `pending_permission_requests`**

`kind` was added to each category in the `get_context_usage` control response in version 0.3.268 of the TypeScript Claude Agent SDK. Its values are used, free, buffer and deferred, matching the `context_usage` rows of the `/context` result. `pending_permission_requests` changed in the same release: the `initialize` success response always includes it, empty when nothing is pending, so that clients can tell that case apart from an older CLI.